**Two audiences that have to agree**

An audience appears in two places during programmatic MCP tunnel setup on Claude Platform: on the federation rule (`fdrl_...`) and in the request that mints the host's OIDC JWT. The two must match. Along with minting, the operator registers the issuer and sets the rule's subject, following the Workload Identity Federation steps for the host's provider. The finished JWT goes into `ANTHROPIC_IDENTITY_TOKEN` before `docker compose run --rm setup` is executed. MCP tunnels are a research preview feature.